**Q: When the Claude Messages API compacts my conversation automatically, how is the resulting summary handled? Is it stateful?**

It is stateless. With threshold compaction (beta, header `compact-2026-01-12`), the API detects that input tokens have reached your trigger and generates a summary of the current conversation partway through the request. The summarizing happens on the server, but the compaction results are returned and round-tripped statelessly through the API response. This handling is described for the `/v1/messages` endpoint with `context_management`, where the feature is also eligible for zero data retention, with restrictions applying to Covered Models.